Both update (`POST /v1/environments/{id}`) and archive (`POST /v1/environments/{id}/archive`) leave existing Claude Managed Agents (beta) sessions undisturbed. An environment is the reusable template that containers are created from. An update applies only to new containers, so a session that already exists keeps the config it started with. An archive makes the environment permanently read-only and unavailable to new sessions, yet existing sessions continue running.